**Q: I switch between a couple of `ant` logins. Today, in a self-hosted sandbox demo from anthropics/claude-quickstarts, `ant apply` printed `tracks resources on workspace X, but the credentials in use target Y`. What does it want from me?**

A: It is telling you that `claude-lock.json`, the file where `ant apply` records the IDs of resources it created, was written with different credentials: another `ant` profile or another org. The runbook for these demos gives two ways forward. To keep working with the resources the lockfile tracks, re-run with the profile that wrote it, using `--profile`. To work in the workspace your current credentials target, delete the lockfile, and `ant apply` creates fresh resources there.